A field sales rep named Tomás does most of his work from an Android phone, while his teammate Lena uses Claude Desktop and their manager works in Cowork. Tomás heard Lena describe choosing how her connected services load into a chat, and he assumed this was a desktop perk or something reserved for certain accounts.

He has it too. Claude's tool access modes, which determine when and how connectors (the services a person has connected to Claude) are loaded into a conversation, are available for all users. They are offered on Claude, Cowork, Claude Desktop, and Claude Mobile, on both iOS and Android. All three colleagues can pick among the same modes, Auto, Always available, and On demand, and each pick applies to the one conversation in which it was made.